**Can a stray `ANTHROPIC_API_KEY` on the host leak into my Java client's requests if I set `authToken` and also call `fromEnv()`?**

In v2 of the Anthropic Java SDK it could: a key or token that `fromEnv()` found might be sent alongside your credential or in place of it. In v3, which uses API version `2026-10-21`, the credential you set on the builder (`apiKey`, `authToken` or `configurationProvider`) is the only one. `fromEnv()` then takes no credential from the environment or from a profile on disk, whether you call it before or after.

```java
// v3: sends only the token
AnthropicClient client = AnthropicOkHttpClient.builder()
    .fromEnv()
    .authToken(authToken)
    .build();
```